Two engineers have just joined a small company whose sales team uses an in-house desktop tool for Zoom calls with clients. Their lead, Amara, notices that nobody can say which combination of versions was last known to work, and she wants that settled before anyone upgrades anything. The partner-built Zoom plugin in anthropics/knowledge-work-plugins covers this in the Version Drift troubleshooting guide of its Electron Meeting SDK skill. Because Electron integrations are sensitive to dependency drift, the first two steps of the guide's control strategy are to "Pin tested Electron + SDK versions" and to "Keep a compatibility matrix in your project docs." Pinning means fixing the project to versions that have been tested. The matrix is a record of which versions work together. Amara's team would pin its tested pair and write the matrix into the project's documentation.